**Q: I just installed the legal-builder-hub plugin from claude-for-legal. What is it going to ask me first?**

The `cold-start-interview` skill of `legal-builder-hub` (in the GitHub repository anthropics/claude-for-legal) opens its interview by offering to help you find and install community legal skills, which it describes as "things other lawyers have built and shared." It then asks what kind of lawyer you are so that it can recommend a starting pack. Before the practice profile comes Part 0, which has two quick questions: who will be using the plugin day to day, and which connectors are actually connected. According to the skill, those two answers shape how the plugin works, not what it can do.